`--hold-idle-file` and `--max-hold-min` are options of `self-hosted-runner` that arrived in version 2.1.311 of Claude Code, Anthropic's agentic coding tool. Their purpose is to keep an idle session for as long as your host reports processes that the session left running. The changelog introduces the two options together in a single entry.